**`/notifications` in Claude Code**

`/notifications` is a Claude Code command that lists the notifications belonging to the session you are in. Typical entries are a login that is about to expire or an MCP server that needs you to sign in. The command requires Claude Code v2.1.348 or later. It is also rolling out gradually, so a recent enough version may not have it yet: type `/` at the prompt and see whether the command menu includes it.